A pet supply shop logs a summary of how Claude reached each ticket label. The logger works on long, tangled complaints, then crashes on a message that says only "Where is my package?" The code had assumed every response would include that summary.

The shop's Claude API requests use adaptive thinking, set as `thinking: {"type": "adaptive", "display": "summarized"}`, and the summaries come from the response's `thinking` blocks. Under this setting Claude can skip thinking on a simple ticket, so some responses contain no `thinking` block.

The logger has to treat that block as optional. Code that reads the label should also pick out the text block by its type instead of by position. With the Anthropic Python SDK, where `message` is the response:

```python
summary_and_intent = next(
    (block.text for block in message.content if block.type == "text"), ""
)
```

This finds the text whether or not thinking took place.